**Q: If I describe the whole contractor arrangement upfront, I assume the worker-classification skill won't make me answer everything again. Correct?**

Correct. The worker-classification skill, part of the employment-legal plugin in Anthropic's claude-for-legal repository, tells Claude to extract what the attorney has already supplied and ask only about the gaps. Its instruction reads: "Do not re-ask information already provided." The skill also draws on saved configuration. Its first instruction is to load this file:

```
~/.claude/plugins/config/claude-for-legal/employment-legal/CLAUDE.md
```

Two things come from that file. One is the jurisdictional footprint, which the plugin learns in its first-run interview by asking which states and countries the company has employees in. The other is the escalation table, the jurisdiction-aware table that the skill follows when it recommends escalating a matter.